A platform that was reached and searched but has no holdings for the household needs to be reported as empty, along with the search that was run. Marking it "— pending" would wrongly tell the advisor that figures are on their way, and asking the advisor to choose among candidates would wrongly imply that a different client turned up. The return status for this outcome is `NOTHING FOUND`, and the handling is laid down in alts-brief, the alternative-investments skill in Anthropic's Claude for Financial Advisors plugin.